Follow-up prompts let a user personalize an interactive PDF form after Claude has created it. In the same conversation, the user specifies any design or formatting changes the form needs. One example is uploading a company logo and brand colors, then writing: "I've uploaded our company logo and brand colors—can you update the PDF to include both? Keep the current layout but match our style guide."